**What comes before creating an account**

Creating an account isn't the first move when Sign in with Claude (beta) returns a `sub` claim that no account holds yet. The app first searches for an account with the user's email address, which prevents duplicates. With no match, it shows its privacy policy and its own terms, then creates the account, saves the `sub` on it and starts its own session for the user. The search by address is possible only if the authorization request asked for the `email` scope, as in `openid email`.